After computing its five views (channel trend, funnel conversion, campaign return, product performance and customer sentiment), the growth-pulse skill in Anthropic's Small Business plugin tells Claude to connect them into a story. The skill's reasoning is that "Five views on their own are still a dashboard." Claude looks for the single sentence that explains the period and opens the report with it.